Handing a member one administrative area, for example billing, doesn't require promoting that person to Owner on the Claude Enterprise plan. A custom role can carry admin permissions for individual areas, including billing, privacy, and identity. When the member should receive every admin permission that an Owner has, the custom role can do that through a permission called Owner access.